**Inherited an eval harness with a "second chance" scoring option switched on. Does it matter when I'm comparing cheaper Claude configs?**

It matters, and it should be off before you trust any arm. If that option automatically retries a case and marks it passed when either attempt passes, disable it for the whole cost-reduction search. With it enabled, a configuration that fails a case first and succeeds on the retry gets the same mark as one that succeeded outright, so the score hides a difference you are trying to measure. Treat this as one of the wiring checks for each arm (each configuration being compared), alongside recording the model id from the API response and confirming that usage fields are present for every case. Numbers collected while the option was on should not decide a winner.